Research results in a prep document from Anthropic's `/pre-meeting` skill are split between two places. The Sources lines of the research read sit beneath "Sources and as-of" in the Data Note. The entries themselves, one for each topic searched, kept exactly as returned and in search order, appear among the talking points, preceded only by the underperformance point. The Claude for Financial Advisors pre-meeting template titles that block "Research platform — [provider] — For discussion" and identifies it as source 9.